**Worked example: will this vault credential match the GitHub MCP server?**

Consider an agent in Claude Managed Agents (beta) that declares this Model Context Protocol (MCP) server in `mcp_servers`:

```json
{ "type": "url", "name": "github", "url": "https://api.githubcopilot.com/mcp/" }
```

A session is started with the Python SDK and a vault, which is a registered set of credentials:

```python
session = client.beta.sessions.create(
    agent=agent.id,
    environment_id=environment.id,
    vault_ids=[vault.id],
)
```

The platform looks in the vault for a credential, for example of type `static_bearer` or `mcp_oauth`, whose `mcp_server_url` refers to the declared server. Before comparing, it lowercases the scheme and host of both URLs and drops default ports and trailing slashes. Here are candidate values for `mcp_server_url`:

| Candidate | Match? | Reason |
| --- | --- | --- |
| `https://API.githubcopilot.com/mcp/` | Yes | Host casing is normalized |
| `https://api.githubcopilot.com/mcp` | Yes | Trailing slash is ignored |
| `https://api.githubcopilot.com:443/mcp/` | Yes | Default port is stripped |
| `https://api.githubcopilot.com:8443/mcp/` | No | Non-default port |
| `https://api.githubcopilot.com/v2/mcp/` | No | Different path |
| `https://other.githubcopilot.com/mcp/` | No | Different subdomain |

Suppose the vault holds only one of the last three. The mismatch does not make the create call fail, because creation validates neither credentials nor connectivity; it does check the host against the environment's networking. The connection is then attempted with no authentication, and the session remains usable even if the server turns it away.